**The Notion Memory plugin: purpose and contents**

Notion Memory is a plugin in the Claude marketplace. Its stated purpose is long-term memory for Claude across sessions, and Notion is the means by which it provides that memory.

The plugin includes five skills. One is its own, named notion-memory. The other four are bundled in, and the marketplace listing describes them as "the 4 official Anthropic Notion skills": knowledge-capture, meeting-intelligence, research-documentation and spec-to-implementation. In the plugin's list of contents, each of these four names carries a "notion-" prefix.

Two of the bundled skills show how different the starting material can be. The first, notion-knowledge-capture, begins with a chat. According to the listing, it transforms conversations and discussions into structured documentation pages in Notion. The skill picks up insights, decisions and knowledge from the chat context, gives them an appropriate format and saves the result to places such as wikis.

The second, notion-spec-to-implementation, begins with a written spec, which may be either a product spec or a tech spec. The listing says that it turns such specs into concrete Notion tasks that Claude Code can implement. To do so, it breaks the spec pages down into detailed implementation plans, and those plans contain clear tasks and acceptance criteria.

Both skills end their work in Notion, but with different results. Knowledge capture records what a conversation contained as documentation, while spec-to-implementation produces tasks and plans for work that is still to be built.